A startup's operations lead has applied all the configuration files for her Slack briefing agent, yet she cannot see where its two secret tokens are supposed to go. In the Daily brief quickstart (anthropics/claude-quickstarts), they are added in a separate step. A vault is the Claude Managed Agents resource that holds credentials, and `ant apply` manages the vault container but never its contents.

The script `agents/setup.sh` fills the gap in two ways. It adds the two credentials, the Slack bot token and the GitHub read-only token, with this command:

```
ant beta:vaults:credentials create
```

It also writes the vault's ID into `vault_ids` in `deployment.md`. That second step is needed because a deployment takes vault IDs, not a file reference, so pointing at `vault.yaml` would not attach it. If `vault_ids` ends up empty, she re-runs `agents/setup.sh`.